**`Some saved sign-ins can't be read from your Mac's keychain`**

This variant of Claude Code's `Couldn't save your login` error on macOS reads:

```text
Couldn't save your login. Some saved sign-ins can't be read from your Mac's keychain. Unlock it if it's locked, then try again. If it keeps failing, run /logout or claude auth logout, then log in again. Logging out also signs you out of MCP servers and plugins.
```

Unlock the keychain and retry first. Should that not work, log out with `/logout` or `claude auth logout` and sign back in, keeping in mind that your sign-ins to MCP servers and plugins end as well.